A chat and the event recording its creation do not necessarily last the same length of time. The chat itself, like file and project content, stays for as long as the organization's configured retention rules say (indefinitely by default) unless a user deletes it earlier. The event lives under a separate 6-year retention period that the organization's content retention policy does not alter. That separate period belongs to the Activity Feed of Anthropic's Compliance API.